**The `instructions` string in a two-way Claude Code channel**

`instructions` is a string option of the `Server` constructor, and in a two-way Claude Code channel it should tell Claude two things: to route replies through the reply tool, and which attribute of the inbound `<channel>` tag to pass back. A channel is an MCP server that pushes events into a session (research preview), and the reply tool is the MCP tool Claude calls to send messages out. This TypeScript value names `chat_id` as the attribute:

```ts
instructions: 'Messages arrive as <channel source="webhook" chat_id="...">. Reply with the reply tool, passing the chat_id from the tag.'
```